A greyed-out name in the **Manage access** screen of Claude Enterprise smart reports means the member can't yet be added as a delegate. The cause is their access level. Delegates get permission to run reports through a custom role, such as the automatic **Smart Reports delegates** role, and such roles require a particular level. The fix is made in **Organization settings > Members**, or in the identity provider where it controls access levels, by switching the person to **Custom roles**.